**We ran Claude Opus 4.5 with a thinking budget plus the interleaving beta header. Surely that setup carries over unchanged when we switch to Claude Opus 4.6?**

Only partly. Claude Opus 4.6 (`claude-opus-4-6`) still accepts legacy manual extended thinking (`type: "enabled"` with `budget_tokens`) as well as adaptive thinking, but only adaptive thinking interleaves on it. The `interleaved-thinking-2025-05-14` beta header applies to Claude Opus 4.5, Claude Sonnet 4.5, Claude Haiku 4.5 and, in deprecated form, Claude Sonnet 4.6, not to Claude Opus 4.6. For thinking between tool calls, set this in the Claude API request:

```json
{"thinking": {"type": "adaptive"}}
```

Thinking is off by default on Claude Opus 4.6, so send the parameter explicitly. Depth is then steered with `effort` inside `output_config` instead of a token budget.